`mid-conversation-system-clear-at-2026-08-21` and `mid-conversation-output-config-2026-07-01` are separate Claude API betas, and each extends mid-conversation `role: "system"` messages in its own way. The first enables `clear_at: "next_user_message"`, which makes a reminder render for one turn. It covers the same models and platforms as mid-conversation system messages themselves. The second enables `output_config: {effort: ...}` on a system message with `content: []`, which changes effort for later turns and has its own model list. Plain mid-conversation system messages need no beta header.